**Q: I need a sequence for our project tracker. What are the access milestones for becoming an EFS platform on Google Cloud?**

There are four, done once and in this order, for Enterprise Frontier Safeguards (EFS, beta) on Claude models on Google Cloud (Google managed):

1. Link each Google Cloud project you'll use in Anthropic's Verification Portal. Buckets and the encryption key may live in a different project from the one that calls Claude, and that project gets linked too.
2. Ask your Anthropic account team to approve your organization as an EFS platform.
3. Accept the EFS terms for customer use when the team asks.
4. Receive the Terraform module for your buckets, which the team sends once you're approved.

These milestones aren't repeated when a new end customer joins.